Trusting a parent folder isn't enough to make Claude Code run a project's marketplace header command, and starting a `-p` or SDK session in the project doesn't substitute for trust. The user has to accept the workspace trust dialog for the exact folder. This requirement covers a `headersHelper` command, which generates request headers as JSON, when it is set on a marketplace `url` source in the project's `.claude/settings.local.json` or `.claude/settings.json`.